Several independent passes over one code change do not require several reviewer definitions. In Claude Managed Agents (beta), a lead agent can hand the same brief, the changed paths plus the invariants that must hold, to three threads at once and run a test-writer task alongside them. The threads do not see one another's conversation, and their findings may overlap, so the lead merges and de-duplicates them. All three threads are spawns of one concurrency reviewer, listed once in `predefined_agents`.